Inside a `bash_code_execution` call, the shell sub-tool of the Claude API's code execution tool, `$OUTPUT_DIR` points to a directory that was created new and empty for that call. Once the command finishes, the files sitting at the top level of the directory are captured. Each one comes back as a `file_id` entry in the `content` list of the call's result. Anything saved in another location, such as `/tmp`, remains in the container and is not returned.